**How reasoning ends up in the prompt cache during tool use**

In a tool-use loop on the Claude API, an application returns Claude's earlier reasoning together with a tool result so the conversation can continue. That reasoning is cached alongside the rest of the follow-up request's content, even when the request has no explicit cache markers. A developer cannot place a marker directly on the reasoning itself. In API terms, thinking blocks do not accept `cache_control`, and they enter the prompt cache only with the content around them.